The IT lead of a materials startup, an Owner on a Team plan, wants to decide which machines her scientists' analyses may run on.

On Team and Enterprise plans, an Owner controls this in **Organization settings > Claude Science**. The settings appear only after Claude Science is set up, and not every organization has them yet. There are four:

- **Cloud** runs code in Anthropic's cloud and is on by default.
- **Members' computers** runs code in a virtual machine on a member's own computer. It is on for Team, while Enterprise chooses during set-up.
- **Remote Control** connects a server or cluster with remote control and is off by default.
- **SSH** connects a server or cluster over SSH, where shell commands run with no sandbox, and is on by default.

If she changes nothing, her Team organization has everything except **Remote Control** on.